**Q: I'm new to in-app purchases and just got the RevenueCat plugin for Claude Code. How would I add my iPhone app to RevenueCat with it?**

Use the `/rc:create-app` slash command. It walks you through setting up an iOS or Android app in RevenueCat, covering store credentials and SDK code snippets. An example invocation for an iOS app looks like this:

```
/rc:create-app ios com.myapp.bundle
```

Here `ios` names the platform, and `com.myapp.bundle` is a placeholder bundle ID that you replace with your app's own. The same command also handles Android apps. If you would rather set up the whole project, including products, entitlements, and offerings, the plugin's Project Bootstrap agent automates that.